**A manual switch-off that came back**

At a language-learning company, an on-call engineer disabled the test pipeline's federation rule in the staging workspace by hand to stop a noisy job. The next day someone applied an unrelated Terraform change, and the rule was enabled in staging again.

This is how the Anthropic Terraform provider treats that edit. The configuration had an `anthropic_federation_rule_workspace`, the resource that enables a federation rule in one more workspace, naming staging. When the rule gets disabled there outside Terraform, the following `terraform plan` displays the difference and the following `terraform apply` re-enables it.

A rule disabled by accident is therefore repaired by planning and applying. A deliberate shutoff belongs in the configuration. If the rule's `applies_to_all_workspaces` is `true`, disabling it in one workspace edits only the `workspace_ids` list, and the rule stays enabled in every workspace.